**Our sales lead says PayPal's reps save about 45 minutes a week with some custom Claude plugin. Is she remembering that correctly?**

She is. PayPal's customer case study on claude.com reports an average of 45 minutes saved per sales team member per week. The savings come from a custom-built plugin that PayPal's sales team has used since August 2025. That plugin was built specifically for two jobs: pipeline management and account risk review. The 45 minutes is an average per user per week, as reported in the case study, and it is one of the two headline results listed there, alongside 12,000+ Claude Enterprise monthly active users.